# Decision guide: keeping or rejecting an MCP evaluation question

Anthropic's mcp-builder skill, in the anthropics/skills repository on GitHub, has Claude write evaluation questions for an MCP (Model Context Protocol) server. Each candidate must satisfy all six of the skill's requirements, so a failure on any test below means that it needs rewriting or replacing.

1. **Does it depend on another question?** It must be independent.
2. **Does answering it require a destructive operation?** It must be read-only, with only non-destructive operations required.
3. **Could one tool call settle it?** A complex question requires multiple tool calls and deep exploration.
4. **Would a person care about the answer?** Realistic questions are based on real use cases.
5. **Is there a single, clear answer?** To be verifiable, the answer must be checkable by string comparison.
6. **Might the answer change over time?** A stable question keeps the same answer.

The idea of read-only work appears in two places in the skill. In evaluations it is a requirement on questions. During implementation it appears as `readOnlyHint`, one of four true/false annotations listed for every tool. The other three are `destructiveHint`, `idempotentHint` and `openWorldHint`.

A question that passes all six tests is recorded in the XML evaluation file. It goes in a `question` element, beside an `answer` element, within a `qa_pair`. All the pairs sit under the `evaluation` root:

```xml
<evaluation>
  <qa_pair>
    <question>...</question>
    <answer>...</answer>
  </qa_pair>
</evaluation>
```